Claude in Microsoft Foundry, the route for calling Anthropic's Claude models through Microsoft's Foundry service, comes with two hosting options. One is named Hosted on Azure and the other is named Hosted on Anthropic. The choice between them matters for data handling: where inference runs is described separately for each option, and HIPAA readiness asks for an extra agreement with Microsoft when the deployment is hosted on Azure.